Rendering the Helm chart of a Claude Enterprise MCP tunnel is the moment to check that its images carry the digests of the ones you built for a forward proxy. Before you deploy, a pull Secret must already exist and be named in `imagePullSecrets`. The images themselves are selected in `values.yaml` by a `repository` and a `digest`: `tunnel-client` is configured at `tunnel.client.image`, and `tunnel-gateway`, the proxy, at `gateway.image`.